A proxy setting in Claude Desktop on 3P controls routing and does not enforce it. The setting tells traffic where to go, but nothing in the proxy configuration stops a process on the device from opening a direct connection when the network permits one. On an open network, a PAC (proxy auto-configuration) script that is misconfigured or unreachable can quietly result in direct connections. For a guarantee that traffic leaves only through the proxy, block direct egress at the firewall or secure web gateway and allow only the proxy.